Two data handling limits come with Managed Agents outcomes, the beta Claude Platform feature for rubric-graded iteration. The feature is not eligible for HIPAA, and it is not eligible for zero data retention (ZDR) unless the setup is self-hosted Managed Agents under Legacy ZDR. To see where those limits land in an integration, look for calls to three applicable endpoints: the agents endpoint `/v1/agents`, the sessions endpoint `/v1/sessions`, and the environments endpoint `/v1/environments`.